An on-call engineer at a travel booking company notices her dashboard has gone quiet. She wants to see whether data from the company's Claude organization is still arriving, adjust the setup if needed, and remove an old endpoint her team retired.

In the Claude API's beta Organization reference, a telemetry destination is a registered OpenTelemetry destination, and one path serves all three needs:

```
GET    /v1/organizations/telemetry_destinations/{destination_id}
POST   /v1/organizations/telemetry_destinations/{destination_id}
DELETE /v1/organizations/telemetry_destinations/{destination_id}
```

`GET` shows the destination's configuration, its state and its most recent delivery results, which is where she starts. `POST` changes its settings, its state or the workspaces it covers. `DELETE` removes the retired destination, and its workspace list is deleted along with it.